**Why does re-approving hand me a new access token for some linked customers but `invalid_grant` for others? Same code, same flow.**

Compare their scopes. A Linked billing connection (beta, Claude Platform) links a customer's Claude organization to one of your user profiles, and a repeat approval behaves differently depending on how that connection is scoped. Where the connection has `billing:attribution` alone and the customer approves that scope again, the code exchange returns the existing connection ID with a new access token, which you store. Where the connection has `billing:attribution offline_access` and the customer approves those same scopes again, the exchange returns `invalid_grant` and the connection stays as it was. For that second group, new OAuth tokens come from unlinking the customer and having them link again.